Mechanics at a repair garage talk through engine faults with a diagnostic assistant on Claude Fable 5.1. The app's code slips "mention torque specs" into each user message and strips it out on the next request. It also shortens the morning's turns where they sit, and swaps the system prompt when a different car arrives.

All three habits fail the Claude API's prefix check, which passes a replayed thinking block only while the system prompt, tool list and earlier messages before it are unchanged. A failure might or might not produce a 400 error.

Each habit carries a second cost: the prompt cache is invalidated from the changed point onward. The fixes are turn-scoped system messages (beta) for the reminder, a mid-conversation system message for the new car's instructions, and server-side compaction or context editing for trimming.